An engineer has a fix for Anthropic's Rust SDK that could, in a narrow case, disturb existing programs. He drafts a comment asking the maintainers to bump the version to signal incompatibility. The anthropic-sdk-rust CLAUDE.md tells him not to ask. It defines a breaking release as a major version, or a minor one below 1.0, and says such a release is rare and a maintainer's call. A small, technically breaking change doesn't warrant one. What he should do is describe the compatibility impact in the pull request.

If his change alters behavior that users could depend on, timing matters as well. The file says that kind of change waits for a deprecation cycle or for the next breaking release.